**Q: Reading through MCP history, I noticed that the spec's own schema pointed at draft-07 while 2020-12 was being made the default. Why the mismatch?**

The cause was tooling. When SEP-1613 (created 2025-10-06) proposed JSON Schema 2020-12 as the default dialect for schemas embedded in Model Context Protocol (MCP) messages, the schema for the MCP specification itself referenced `draft-07`. That schema was generated with the `typescript-json-schema` package, which only supported draft-07.

The proposal raised this as an open question. One of the options it listed was leaving the schema alone, on the tentative grounds that it didn't actually conflict with the specification; the others were patching it after generation or changing generators. This describes the situation at the time of the proposal, which is preserved as a historical record.